A single token of printable ASCII, at most 16,384 characters, alone on stdout, followed by exit code 0: these are the requirements for any command that hands Claude Code an API key through the `apiKeyHelper` setting. Log lines and banners on stdout break the first rule, because the key has to be the only thing printed there. When fixing a helper that Claude Code rejects, adjust the command until its output and exit code meet all of these conditions.